A program manager wants to understand what kinds of questions staff bring to Claude, but the records in the agency's OpenTelemetry collector contain no message text. In Claude for Government, no content is captured by default. An administrator changes that with **Telemetry content capture**, a setting on the admin portal's **Config** page that applies to all products and chooses which content each product adds to its telemetry. The categories are **Prompts**, **Claude's responses**, **Tool inputs**, **Tool results**, and **Full requests and responses**.

For the manager's question, selecting **Prompts** adds what members ask, and **Claude's responses** adds the answers. Captured content goes only to the agency's collector and is never sent to Anthropic. One category has a condition: **Tool results** adds tool output only while the beta **Telemetry traces** setting is on.